**Migrating hand-written custom tool execution to the Go session tool runner (Claude Managed Agents)**

Many Go programs built on Claude Managed Agents start with a single event loop that does everything. It prints the agent's replies, approves paused tool calls, executes custom tools (tools that your own program runs) and posts their results. The Go SDK, whose Managed Agents calls live under `client.Beta`, can take over part of that work through `client.Beta.Sessions.Events.NewToolRunner`. The steps below move an existing loop onto it.

1. **Update the SDK first.** A runner from an older release can execute a call that was denied. Use the latest release before switching.

2. **Wrap each tool.** Build every custom tool with `toolrunner.NewBetaToolFromJSONSchema`, which gives you an `anthropic.BetaTool`. Give it exactly the name that the tool has on the agent.

3. **Delete what the runner now does.** Remove the code that executes allowed custom tool calls and the code that sends their results. The runner does both, and it also reconnects by itself.

4. **Keep what the runner never does.** Confirmations stay with you, and so does displaying agent messages, since the runner sends no confirmations and shows none of the agent's text. The branch below has to survive the migration:

```go
current := stream.Current()
if current.EvaluatedPermission == anthropic.BetaManagedAgentsAgentEvaluatedPermissionAsk {
    // decide allow or deny, then send an OfUserToolConfirmation event with ToolUseID: current.ID
}
```

5. **Make the remaining loop last the whole turn.** What is left becomes a function that runs beside the runner, for example `followSession`. Sending the `user.message` is its job. It also needs its own reconnect logic and must not return until the turn is over, because its return is what stops the runner.